`schema_enforcement_failed` is a stop that a Claude eval harness may encounter. If the application under test doesn't recover from it, the eval handles it the way it handles a refusal: as a graded outcome, not an error, recorded under its own metric. Any partial output that came with the stop must never be scored as a pass.